AngelList claims in its Claude marketplace listing that it "runs more of a fund's operations than any other platform." The operations it names are formation, banking, capital calls, distributions, taxes and reporting. The listing calls AngelList the system of record that a fund already runs on, and says AngelList MCP (Model Context Protocol) makes all of this queryable from wherever the user works.